Accuracy-only comparison is an unreliable way to choose between two variants of a Claude app, such as two prompts for the same classifier. The variant with the higher accuracy may have traded recall (true positives caught) for precision (flags that were right), or shifted the false-positive rate, and a single number hides that. The remedy is a report with one column per confusion-matrix metric. The tradeoff then becomes visible, and the app's owner can decide which side of it they care about.